**Q: I'm a developer on a Claude Team plan and I'd like Claude reviewing our GitHub PRs. Can I switch that on myself, and what's involved?**

You can do it yourself only if you are an Owner or a Claude Ship admin of your Claude organization. Those are the roles that turn on Code Review, the pull request review feature for Team and Enterprise plans. Otherwise, ask someone who holds one of them.

Setup involves checking the requirements, installing the Claude GitHub App, and making three choices: which repositories get reviewed, which review level to use (Quick, Standard, or Deep, which sets how thorough each review is), and when reviews run. In the meantime, you can run `/code-review` in your own Claude Code session on any plan.